Someone who wants to design, scaffold or develop a brand-new plugin for Claude Cowork can do so through guided conversation and receive an installable `.plugin` file at the end. This works only in the Cowork desktop app environment, because the finished file is handed over through the outputs directory. The skill that runs this process is create-cowork-plugin, which belongs to cowork-plugin-management in Anthropic's anthropics/knowledge-work-plugins repository on GitHub.